**Q: Since the ToolUniverse tools are vetted, I assume ToolUniverse owns the data and guarantees that what Claude pulls from it is correct. Right?**

That assumption is mistaken. ToolUniverse, which Claude uses through a desktop extension in the Claude Desktop App, provides access to third-party scientific databases and services such as UniProt, PubChem, and PubMed. By its own disclaimer, it acts solely as an integration platform. All copyrights and intellectual property rights in the data, content, and services stay with their original sources and owners. ToolUniverse also takes no responsibility for whether these external resources are accurate or complete, or for whether they remain available.